Switch date is the term for the single day on which Anthropic carries out three actions when a new key replaces the ECDSA key of the Access Transparency transparency log (beta). Signing moves to the new key. The `axt-verify` release carrying that key is published. Every organization's latest checkpoint, its signed commitment to the log's entries, is reissued under the new key, including for logs that have not grown. Releases of `axt-verify` have their keys built in and never read one from the API.